**Controlling the amount of thinking**

To make Claude Opus 5.6 think more or less, adjust its effort, the primary setting for that purpose. Begin at `medium`, the level that applies by default. The name to look for depends on the SDK language. A C# or Go developer sets `OutputConfig.Effort`, a Java or PHP developer sets `outputConfig.effort`, and the Claude API parameter itself is `output_config.effort`.